**Three Docker hosts run our Claude Enterprise MCP tunnel stack. If I add the route on one, am I done?**

Not yet. The steps for adding a route must be followed on each cluster or host that runs the tunnel stack, so you repeat them on all three:

1. Check that the proxy's server certificate covers the route's new hostname.
2. Map the route name to the MCP server's internal URL.
3. Check the proxy settings, which all routes share.
4. Apply the change to the running tunnel stack.

The same holds for clusters deployed from the chart. Teams that use Argo CD have one more thing to do: turn off automated sync for these steps.